**I've used plenty of tools that export AWS secrets into the process environment. Does Claude Desktop on 3P do the same when users sign in with AWS in the app?**

It doesn't. With in-app AWS sign-in for Amazon Bedrock, Claude Desktop on 3P never passes the secret values as environment variables. At the start of each task or Code session, the app takes the IAM Identity Center token it stored at sign-in and exchanges it with Identity Center for short-lived AWS credentials. Those credentials are scoped to the AWS account and permission set in your configuration. The app writes them to the session's AWS credentials files, and the session reads them through `AWS_SHARED_CREDENTIALS_FILE` and `AWS_PROFILE`.